**`content[].text`: what an MCP tool should return**

`content[].text` is the part of an MCP tool result that Claude reads, so the `build-mcp-server` skill's tool-design reference (`mcp-server-dev` plugin) says to make it parseable. Structured data should come back as JSON:

```typescript
JSON.stringify(result, null, 2)
```

Mutations should return a short confirmation such as "Created issue #123". Results should include the IDs Claude will need for follow-up calls. Huge payloads should be truncated with a statement saying so, for example "Showing 10 of 847 results. Refine the query to narrow down."